Appearing in the key set and signing agent tokens are two independent roles for a key in self-hosted Claude Managed Agents. The signing key is the one that `key_file`, `key_secret`, or `kms_key` points to. Extra PEM public keys, needed when you rotate that key, enter the key set through `agent_identity.published_key_files`, and the server doesn't sign with a key because it's on that list. If you serve keys from more than one URL, each of them needs the refreshed key set after every change.